Delegated access is the permission model of Claude's Microsoft 365 connector, and it covers all of the connector's access to SharePoint, OneDrive, Outlook, and Teams. It means that Claude acts on behalf of the signed-in user. Whatever that user's Microsoft 365 account can already read sets the limit on what Claude reads, and whatever the account can already change sets the limit on what Claude changes. Connecting gives Claude no reach beyond the account itself.